Every machine behind a greenhouse-control agent loads the same shared file of secrets: the dashboard, the agent server and the boxes that run shell commands. A developer wants to split the file so that each piece gets only what it uses.

Self-hosted Claude Managed Agents has three credentials, and each belongs to particular holders:

| Holder | Credential | Authenticates |
| --- | --- | --- |
| Applications, the `ant` CLI, the admin CLI | Server API key | Requests to your server |
| The server | Inference credential | Model calls to your inference provider |
| Workers that poll the server | Environment key | One environment's work queue and its sessions |

The dashboard is an application, so it gets the server API key. The boxes run workers, the programs that execute the agent's shell and file tools, so they get an environment key. The inference credential goes to the server, since applications and workers don't need it.